**What exactly does `apply-seccomp` do before my command runs?**

It carries out the second of two stages in the Linux seccomp setup of Anthropic Sandbox Runtime (srt), after the outer bwrap (bubblewrap) sandbox exists and the socat network bridges are listening. `apply-seccomp` creates a nested user+PID+mount namespace and remounts `/proc`. Inside that nested namespace it acts as PID 1, a non-dumpable init/reaper. It then forks, applies the seccomp filter via `prctl()`, and execs your command. From that point the command runs with all of the sandbox's restrictions plus the block on creating Unix sockets.